Nine well-formed messages and one malformed message, submitted together while creating a Claude Managed Agents session, produce no session at all. The platform checks every event against the content rules that the send-events endpoint applies, and it rejects the entire create request as soon as any event fails them. This all-or-nothing validation governs the `initial_events` array of the session create call.